**Advice for the author of an MCP server that will sit behind a Claude Enterprise tunnel**

Your Model Context Protocol (MCP) server lives on a private network, and your organization wants its members to call it from claude.ai. On the Claude Enterprise plan, once Anthropic has enabled MCP tunnels for the organization, the server can be added as a custom connector. Requests arrive through a tunnel stack that runs inside your network. Three parts of that arrangement touch your work.

**Supply an internal address.** The stack keeps a route to every MCP server it serves. A route has a name, chosen by your organization, and a target, which is your server's internal HTTP or HTTPS URL. The stack's proxy, `mcp-proxy`, selects your route by matching the hostname on each incoming request. Give the people who run the stack that internal URL and the path your server listens on, such as `/mcp`.

**Do your own authentication.** A tunnel serves only the organization that created it, but it does not authenticate the callers who come through it. Require OAuth on your server, and expect the same of every other server behind the tunnel. If the authorization server is private as well, OAuth sign-in can be set up through the tunnel.

**Write slow tools so that a second run does no harm.** A call through the tunnel can be interrupted. Consider a tool that rebuilds a search index over several minutes. If the call breaks off and the tool is invoked again, the outcome should be one correct index. Design each long-running tool to be safe to repeat.